A cloud architect preparing a conference talk wants an example of a company that both tested models neutrally and kept control over its infrastructure. Wordsmith, a legal technology company serving in-house legal teams, fits both points in Anthropic's customer case study. Wordsmith implemented Claude as the core of its drafting engine after its model-agnostic evaluation framework, one not tied to any single model, "lit up green" across the board. The integration with AWS Bedrock then provided the infrastructure control Wordsmith needed in three forms: ephemeral (short-lived) data handling, jurisdiction locking, and scalability across regions. The case study says that with Claude, Wordsmith ensures data remains ephemeral and jurisdiction-locked for EU and US requirements.